Authorized teams in sales, customer support, QA, CX and operations can put natural-language questions about their customer interactions to Claude and stay inside Claude while doing it. The marketplace listing that names these five groups as the intended users belongs to InfiniteWatch MCP, the connector that brings data from voice calls, text conversations and web sessions into Claude.